**Getting a file's previous content after Claude overwrites it (TypeScript Agent SDK)**

When Claude overwrites a file with the `Write` tool, an app using the TypeScript Agent SDK usually receives the old text in the tool's result. Size is the exception: if the earlier content exceeds about 10 MB, Claude Code computes no diff and returns null in place of the old text, with an empty list of hunks. A freshly created file looks the same, since it had nothing before. The old text lives in `originalFile` and the hunks in `structuredPatch`, both fields of `FileWriteOutput`.

```typescript
function previousContent(output: { originalFile: string | null }) {
  return output.originalFile ?? "(no previous content returned)";
}
```